General desktop work, such as operating a native application, calls for a display of 1280x720 or 1024x768, while a web application is better served by 1366x768 or 1280x800. The upper mark is 1920x1080: staying at or below it prevents performance issues. Choosing a higher resolution adds an obligation, which is to scale coordinates accurately between the screenshot and the screen. These are the display resolution recommendations for the Claude API computer use tool.